CPT and HCPCS Level II are the two code sets that the `procedure-coding` skill in Anthropic's anthropics/healthcare repository assigns. As the skill describes them, a CPT code has five digits, or four digits plus the letter F for Category II tracking codes, and covers physician services, procedures and quality measures. A HCPCS Level II code has one letter followed by four digits and covers supplies, devices and non-physician services that CPT does not cover.